**Decision guide: can this request use a message thread?**

A message thread keeps a conversation on Anthropic's side for a short time so that later Messages API turns send only new messages. The feature is in beta and needs the `thread` parameter plus the `message-threads-2026-08-12` header. Work through these questions before adding it.

**Which platform?** Threads run on the Claude API, Claude Platform on AWS, Claude Models on Google Cloud (Anthropic managed), and Claude in Microsoft Foundry.

**Which organization settings?** An organization with HIPAA readiness enabled, or with Inference hooks turned on, can't use threads. Send full conversations without `thread`.

**Is the work going through Message Batches?** Leave `thread` out. A batch item that includes it ends as an `invalid_request_error` in the batch results.

**Is it a token count?** Token counting answers a request containing `thread` with a 400. Count the full conversation, including `system` and `tools`.

**Does the request use context editing?** Only `clear_thinking_20251015` with `keep: "all"` is accepted. Any other `keep` value, an omitted `keep`, or `clear_tool_uses_20250919` produces a 400.

**Does the agent use async tools?** Some cases are unsupported. A continue request can come back as a 404 when it sends a `tool_result` block with `status: "running"`, or a later block for such a call.

**Is the goal different prices or rate limits?** Threads leave pricing and rate limits as they are. Their benefit is smaller requests and a lower, steadier time to first token as a conversation grows.

**Must the application manage threads as resources?** That isn't possible, because no API lists, reads, or deletes one.